Organization settings are where a Git repository of Cowork plugins gets distributed to everyone in a Team or Enterprise organization. An Owner syncs the repository from there. This path is used instead of **Add marketplace** on the Cowork **Plugins** page, which is how an individual adds a repository as a marketplace of their own.